**The "Excluded (SEP-2243)" divider in the MCP Inspector**

"Excluded (SEP-2243)" is a divider in the sidebar of the MCP Inspector's **Tools** tab. Beneath it, struck through, are tools with an invalid `x-mcp-header` annotation, the marker that asks a client to mirror an argument into an `Mcp-Param-*` header. Hovering shows the reason. One example is the header name `"Bad Header"`, whose space makes it an invalid RFC 9110 token. A conforming client MUST drop such a tool from `tools/list`, and the Inspector explains the drop instead of hiding the tool silently. Reproduce it with `test-servers/configs/xmcpheader-modern-http.json`.